**Terms and header for the Resumable Messages beta**

As a beta feature of the Claude API, Resumable Messages, which lets a paused response finish in a later request, has its own `anthropic-beta` header value: `resumption-2026-10-08`. Anthropic provides the feature under the customer's agreement with Anthropic, for example the Commercial Terms of Service. The Beta Services section of the Service Specific Terms also applies to it.